**Each Claude model in our router has its own fixed system prompt. Nothing is regenerated per request, so thinking is safe?**

Not necessarily. Under preserved thinking on the Claude API, `system` and `tools` may be re-rendered at only three declared boundaries: a new conversation, a user-invoked reset, and a request after compaction that sends no thinking blocks. Switching models isn't among them.

A re-render that persists into later requests on the model that produced the blocks is a break. A fixed prompt per model can be one too, when one model that checks for an unchanged prefix reads another's blocks. Observed on 2026-12-16 in `"error"` mode, moving from Claude Sonnet 5.5 to Claude Opus 5.5 with per-model prompts or tools returned a 400. Send such models the same `system` and `tools`.